To understand how prompt caching behaves between turns, the developer of an appliance-repair assistant has been saving consecutive requests to disk and comparing them by eye. Each request carries a long service manual. He assumes that any built-in help would mean moving the C# code to the beta client.

Cache diagnostics on the Claude API requires no such move, since it is non-beta in the C# SDK. It is requested by setting `Diagnostics` and pointing `PreviousMessageID` at the earlier message:

```csharp
var message = await client.Messages.Create(new MessageCreateParams
{
    Model = "claude-opus-5-6",
    MaxTokens = 1024,
    Diagnostics = new() { PreviousMessageID = previousId },
    Messages = [ new UserMessageParam { Content = "The dryer still squeaks" } ],
});
```

The variable `previousId` holds the earlier message's id. The other key types for this feature are `CacheControlEphemeral` and `ContentBlockParam`.